The stdio transport is one of the ways a Model Context Protocol (MCP) client and server exchange messages, as defined in specification version 2026-07-28. With stdio, the client starts the MCP server as a subprocess, and the two sides talk through that subprocess's standard streams. The server takes incoming JSON-RPC messages from `stdin`, its standard input, and sends its own JSON-RPC messages out on `stdout`, its standard output.